An IT administrator is asked to review a new Claude add-on before the accounting team installs it. His first question is simple: which address does it talk to?

The add-on is the Arfiti plugin from the Claude marketplace, which brings the Arfiti finance system into Claude. Its listing shows one connector, and that connector is named Arfiti. It connects to this host:

```
mcp.arfiti.com
```

The plugin's skills depend on this link. The arfiti-erp skill, for instance, operates the Arfiti ERP "through its MCP connector", and skills such as arfiti-billing and arfiti-configuration do their work through the MCP tools. The administrator can write mcp.arfiti.com into his review as the destination of the Arfiti connector.